Claude for Outlook is Anthropic's add-in that brings Claude into a user's inbox, and it was announced in public beta for all paid plans. When a user asks it to triage the inbox, it sorts messages into three groups. The first is what needs the user's response, the second is what Claude can draft for the user, and the third is what is noise.